To authenticate a script that approves members' requests for directory connectors in a Claude Enterprise organization, use an Admin API key and make sure it has the right scope. The beta endpoint `POST /v1/organizations/connector_requests/{directory_connector_id}/approve`, called Approve Connector Request, takes as its credential an Admin API key whose scope is `write:connector_requests`.